An administrator at a regional library, Dana, is asked to host a Model Context Protocol (MCP) server whose tool writes short blurbs about new books. She would prefer not to provision and store one more secret on that machine, and the developer would prefer not to write model integration code.

Both preferences are met by MCP sampling. In sampling, the server asks a connected MCP client to call a language model like Claude on its behalf. The server therefore needs no API keys or credentials for Claude, and it doesn't have to integrate with language models directly, which reduces its complexity. The blurb tool builds a prompt and requests text with `create_message`. The client, which has its own connection to Claude, handles the request in a sampling callback and sends the text back.